**Identical thread code succeeds under one organization's API key and fails under another's. Same model, same payload. How?**

Look at the settings of the organization where it fails. Message threads, the Claude API beta (header `message-threads-2026-08-12`) that lets you send only new messages each turn, are not supported for organizations with HIPAA readiness enabled. They are also unsupported for organizations that have Inference hooks turned on.

The error can confirm which applies. In a 400 with `error_code` `thread_unsupported_request`, the `error.details.unsupported` field, when present, holds `hipaa` or `inference_hooks` for these two cases. Since the cause is the organization's configuration and not your payload, send the full conversation without the `thread` parameter under that organization.